**Q: Only one of my two tag headers reaches our proxy now. One is spelled `X-Tag` and the other `x-tag`. Is this a bug in the new Anthropic Python library?**

It is intended. The `anthropic` Python SDK 1.x matches header names case-insensitively when it merges `default_headers`, `extra_headers`, `with_options(default_headers=...)` and `ANTHROPIC_CUSTOM_HEADERS`. To the SDK, `X-Tag` and `x-tag` are one header, so the later entry replaces the earlier one and only that value is sent.

Decide first whether your application really relied on both lines arriving. If it did, send a single header whose value joins the two with a comma:

```python
extra_headers = {"X-Tag": "batch,nightly"}
```

If the later value was always meant to win, there is nothing to edit. The same matching lets an entry replace a header that the SDK sets itself, whatever casing you use.